**Claude Opus 4.6 and Claude Sonnet 4.6 are the same generation, so surely their Amazon Bedrock IDs end the same way?**

They don't, and the cutoff falls between those two models. Claude Opus 4.6 is the final Bedrock model ID with the `-v1` suffix, and Anthropic stopped using the suffix beginning with Claude Sonnet 4.6:

```text
anthropic.claude-opus-4-6-v1
anthropic.claude-sonnet-4-6
```

The later IDs follow Claude Sonnet 4.6 and finish at the version number, as in `anthropic.claude-opus-4-7`, `anthropic.claude-opus-4-8` and `anthropic.claude-opus-5`. When you upgrade a Bedrock integration from Claude Opus 4.6 to Claude Opus 4.7, remove the `-v1` as well as changing the digit.